**How do I get the token count after streaming a reply in Python?**

*I print Claude's reply as it streams, which works. Now I want to log how many tokens it generated. Where is that number?*

With the Claude API Python SDK, call `stream.get_final_message()` once your loop over `stream.text_stream` ends, while you are still inside the `with` block. It returns the full message, and the output token count sits at `final_message.usage.output_tokens`:

```python
with client.messages.stream(
    model="claude-opus-5-6",
    max_tokens=64000,
    messages=[{"role": "user", "content": "Hello"}]
) as stream:
    for text in stream.text_stream:
        print(text, end="", flush=True)

    final_message = stream.get_final_message()
    print(f"\n\nTokens used: {final_message.usage.output_tokens}")
```

Here `text_stream` yields the text pieces as they arrive, so the user sees live output and you still get the complete message object afterward.